**Giving Claude ongoing work in Slack**

Some jobs in a Slack channel keep coming back: someone has to keep an eye on other channels, track a pull request, or post a status update every morning. Claude Tag can take these on as standing work that runs on a schedule, and any channel Claude belongs to is a valid place to assign it. The term Claude Tag uses for such a job is a routine.